# Incident review: one schema per customer and a wave of 429s

This blameless review covers a hypothetical invoicing service that uses JSON outputs, the part of Claude's structured outputs feature in which a JSON Schema defines the shape of the response. It calls `claude-sonnet-5-6` on the Claude API. Some rules and limits differ on Claude 5.5 and earlier models.

**Change shipped.** A release began inserting each customer's company name into the `description` of two schema fields.

**What we saw.** Live requests started failing before Claude ran, with a 429 `rate_limit_error` and the error code `schema_compilation_rate_limit_exceeded`. Schemas we had used for weeks failed as well.

**Why.** The API compiles a JSON output schema before Claude runs, and every edit triggers compilation, including an edit to `description` text alone. One schema had turned into hundreds, and that variety used up our organization's share of compile time. After the share is spent, previously compiled schemas are exposed to the same error. Even an untouched schema may be compiled again, and large schemas can add latency when that happens.

**Batch jobs.** These needed no manual resubmission. When a batched request meets a compilation error, the API goes on retrying it until the batch expires.

**Gap in alerting.** We watched only for the 429. A 529 `overloaded_error` can also arrive before Claude runs, while the API is busy compiling schemas. On Amazon Bedrock and Claude Models on Google Cloud (Google managed), exhausted compile time is itself reported as a 529 instead of a 429.

**Actions.**

1. Remove customer names from descriptions so that we send fewer different schemas.
2. Retry later on the 429 and on the 529.
3. Alert on both status codes.